# Backlog triage: five requests for an internal Claude Enterprise admin portal

A platform team maintains a portal that manages people in a Claude Enterprise (claude.ai) organization. The portal calls the Admin API under `https://api.anthropic.com/v1/organizations/` with an Enterprise Admin API key. The team sorted five feature requests by what that API permits.

| Request | Verdict | Reason |
| --- | --- | --- |
| Let managers create, rename and delete groups | Accept | These writes are supported when the key has the `write:rbac_groups` scope. |
| Let managers add and remove group members | Accept, with a guard | The same scope covers it. Disable the controls for groups with `source_type: "scim"`, because the identity provider provisions those groups and owns their name and membership. |
| Add an editor for custom roles | Decline | Custom roles can only be read through the API. Holding `write:rbac_groups` makes no difference, and edits happen in claude.ai organization settings. |
| Add a "promote to membership admin" button | Decline | Role updates and invite creation take only `user` or `managed`. Owner and membership admin are granted in claude.ai organization settings. |
| Offer group features to the company's Claude Console organization | Decline | Group and custom-role endpoints exist for Claude Enterprise organizations only. |

Two notes went on the accepted tickets. First, the portal's existing edit and remove buttons should be hidden for anyone who holds an administrative role, since the API cannot modify or remove such a member.

Second, no additional API has to be integrated. Claude Enterprise user management belongs to the Admin API itself. The member and invite endpoints are the ones that Claude Console organizations also call, and the group and custom-role endpoints sit in that same API.